**Can I set `limit` to 500 and grab all our WIF service accounts in one request?**

That value is out of range. On the Workload Identity Federation list endpoints of the Claude Admin API (service accounts, federation issuers and federation rules), `limit` is the page size and takes 1 to 100. Leave it out and each page holds 20. In Python:

```python
client = anthropic.Anthropic()

service_accounts = client.organization.service_accounts.list(limit=100)

for service_account in service_accounts:
    print(f"{service_account.id}: {service_account.name}")
```

The `for` loop requests additional pages as it needs them, so you still see every live account. One list works differently: a federation rule's workspaces, at `/v1/organizations/federation_rules/{rule_id}/workspaces`, arrive as a complete set with no pagination.